The `run` subcommand is the part of `axt-verify` meant for a scheduler. It checks your organization's Access Transparency transparency log (beta) and takes two flags ahead of it: `--org` with the organization UUID, and `--state` with the file where progress is kept between runs.

```bash
axt-verify --org 25f6429a-3293-49bf-afed-cb312911554b \
  --state /var/lib/axt-verify/25f6429a-3293-49bf-afed-cb312911554b.state \
  run
```

Schedule it daily at the least. An hourly schedule is also reasonable.